Lucia has one engineer and a chat client that already answers server requests for model completions and shares folder information with servers. She fears a protocol cleanup will force a rewrite in the middle of a busy quarter. Her client uses Sampling and Roots from the Model Context Protocol (MCP).

The path set out in SEP-2577, created on 2026-04-14, asks for very little rework. The proposal argued that deprecating and later removing Roots, Sampling and Logging is less disruptive than moving them to extensions, because many clients and servers already implement them. Implementations can keep using the features as-is during the transition period and simply stop when they are removed. Meanwhile, clients and servers that support them SHOULD keep declaring capabilities such as `ClientCapabilities.sampling` and `ClientCapabilities.roots`, and SHOULD emit a warning when deprecated capabilities are negotiated. Lucia schedules that warning instead of a rewrite.